Chefs using a catering planner want to see why Claude scheduled the prep work in a certain order. The developer turned on thinking in Python, but the reasoning text in the stream comes back empty.

The thinking `display` setting controls this. Many models omit the text by default: `"omitted"` is the default on Claude 4.7 and later models and on Claude Mythos Preview. Setting `display` to `"summarized"` requests a summary of Claude's reasoning. With adaptive thinking, where Claude determines whether to think, the Python SDK call is:

```python
import anthropic

client = anthropic.Anthropic()

with client.messages.stream(
    model="claude-opus-5-6",
    max_tokens=20000,
    thinking={"type": "adaptive", "display": "summarized"},
    messages=[{"role": "user", "content": "Plan prep for a 200-guest dinner."}],
) as stream:
    for event in stream:
        if event.type == "content_block_delta" and event.delta.type == "thinking_delta":
            print(event.delta.thinking, end="", flush=True)
```

On Claude Opus 5.6 the summary arrives after the reasoning ends, so a pause comes first.